**Recognizing a research preview tunnel**

A research preview MCP tunnel can be identified from its page in claude.ai. It carries a **Beta** badge, shows a **Beta token**, or has no **Connect tokens** section; any one of these is enough. An organization that has such a tunnel should read "Upgrading from research preview" before starting a Claude Enterprise tunnel setup.